**Is there an integration in the Claude marketplace aimed at financial advisors? I heard the name Jump but don't know who it's meant for.**

Yes. Jump appears in the Claude marketplace under the tagline "Trusted AI for advisors & financial professionals", so its intended audience is advisors and people who work in finance. The listing describes Jump as the #1 AI platform for advisors and financial professionals; that ranking is the listing's own claim. What gets added to Claude is the Jump connector, which gives Claude read-only access to the meeting data, contacts and documents in a user's Jump account.